**If I leave `version` off an entry in `predefined_agents`, does that mean "always latest"?**

It means latest at that moment only. In Claude Managed Agents (beta), `predefined_agents` is the list under `subagents` or `workflows` that names other agents, and the version behind each reference is fixed at two points: when the listing agent is created, and whenever an update to the listing agent includes that list. A reference without `version` resolves to whatever version is newest right then and stays there as later versions appear.

So an update to the listing agent that changes only its description leaves the references alone. Resending the list with `version` omitted sets those references again, to the latest versions at the time of that update.